Repairing garbled text (mojibake) or other encoding damage is an example of a cleanup with no sensible spreadsheet formula equivalent. In a case like that, Claude may replace the original cells with computed values. The only other circumstance that permits an in-place overwrite is an explicit request from the user. This limit is written into clean-data-xls, the data-cleaning skill in the financial-analysis vertical plugin of the anthropics/financial-services GitHub repository.